The Product Management plugin is an optional part of the feedback synthesis workflow in Claude Cowork, the workflow that clusters customer feedback into themes and writes a one-page Voice of Customer brief. The plugin offers the `/synthesize-research` skill as a starting point. If an admin manages plugins and this one isn't available yet, the setup step can be skipped, because the synthesis prompt works without it.